The Financial Summary of the Equity Research Tear Sheet, as defined by the S&P Global tear-sheet skill in anthropics/financial-services, is built from Query 2:

```
"[Company] annual income statement revenue gross profit EBITDA net income EPS free cash flow total debt cash and equivalents last 4 fiscal years"
```

Although the query pulls 4 fiscal years, the table displays only 3. The earliest year is used solely to compute year-over-year (YoY) growth.